**Back in the beta, a cleanup job of ours removed every version from a few custom Skills but left the Skills themselves. We're dropping the beta header soon. What happens to those empty ones?**

They have no current version for the Claude Skills API to return. A Skill whose versions were all deleted under `skills-2025-10-02` is left out of list responses, and `GET /v1/skills/{skill_id}` answers with a 400 error. Both conditions last until you upload a version to that Skill.

You have two ways forward for each one: upload a version to bring it back, or delete it, which is still allowed. Without the header you won't create more of these by removing a last version, because deleting a Skill's only version returns a 400 error.